`160.79.104.0/21` and `153.61.216.0/21` are the address blocks from which Anthropic sends Inference hooks requests to a Claude Enterprise organization's AI security server. They belong to Anthropic's published outbound IP ranges. Put these blocks on your allowlist; the published inbound ranges don't cover all of them. An allowlist reduces exposure but can't replace signature verification, since other Anthropic egress traffic unrelated to Inference hooks uses the same blocks.